A trucking company's only staff attorney expects a former dispatcher to sue, and she has retained a litigation firm. The firm's partner wants the whole picture, weak spots included.

For this handoff, the internal-investigation skill in the employment-legal plugin of Anthropic's claude-for-legal repository defines an outside counsel briefing, meant for litigation or deeper review. It gives full context, including legal exposure analysis, which the skill keeps out of the HR summary. It also sets out open evidentiary threads, credibility issues that remain contested, and the documents that would be most significant in litigation.

She runs `/employment-legal:investigation-summary` and tells Claude that the audience is outside counsel. The briefing carries the plugin's work-product header, which is taken from `## Outputs` in the plugin configuration and differs by user role as set under `## Who's using this`.